Pausing an agent and changing a memory are two fixes that can't be handed off as a ready-made prompt from risk detection in self-hosted Claude Managed Agents. Where a prompt does exist for a finding (one risky act in a session), it goes to Claude Desktop or to Claude Code in the terminal. Claude Code is asked to verify the finding, suggest the smallest change, and hold for your approval. Look for **Open in** under **Fix with Claude Code**.